Allowing `GetBatchInference` on Claude Platform on AWS grants two abilities at once: reading a message batch's metadata at `GET /v1/messages/batches/{id}` and downloading its results at `GET /v1/messages/batches/{id}/results`. Three managed IAM policies include this action by way of their `Get*` wildcards, namely `AnthropicLimitedAccess`, `AnthropicInferenceAccess` and `AnthropicReadOnlyAccess`. A principal holding any one of them is therefore authorized to fetch batch results as well as metadata.